Estimators at a construction firm see a rejection message in Claude that stops mid-sentence, just before the part explaining how to proceed. The developer's screening service builds that message by listing every matched phrase and then appending the instructions.

The cut comes from a fixed limit in Inference hooks, the feature that lets a Claude Enterprise organization (and only such an organization) run an AI security server returning allow or deny verdicts. The `deny_reason` text that the server returns is what the end user sees when their request is blocked, and it is truncated at 500 characters.

Put the instruction first and shorten the list. A length check in the server's Python tests catches overruns:

```python
deny_reason = "Remove the supplier price table and send your question again."
assert len(deny_reason) <= 500
```

The full match list can live in the server's own verdict record.